**`request_id` in Claude Tag API responses**

`request_id` is a value in the response body that you should quote when you contact support about a failed Claude Tag API request. The Claude Tag API is in beta and available to Claude Enterprise organizations only, and its errors follow the standard Claude API error shape. This field is distinct from `error.details.error_code`, which a response can hold when one HTTP status has several possible causes.